**Q: I'm the accountant on the receiving end of these packets. How do I see what went into a client's estimate from tax-prep?**

The assumptions should be written out for you. Anthropic's small-business plugin includes the tax-prep skill, which tells Claude not to hide any assumption behind a tax figure. It names four kinds to list: the tax bracket, the business type, excluded state taxes, and deductions that were not applied. The stated purpose is that "the accountant has the levers," meaning you can see each input and adjust it. In the skill's own example, an estimate notes that it assumes a 22% bracket and sole proprietorship and asks the owner to confirm both with the accountant.